**A Console sign-in that works although its organization isn't listed**

An administrator may find that a Claude Desktop user is signed in to a Claude Console organization missing from the configured organization IDs, with a warning in `main.log` as the result and the sign-in still in use. That is the expected behavior of Claude Desktop 4.16336.0 or later when `forceLoginOrgUUID` is set without enforcement: the app logs the mismatch and accepts the sign-in. Setting `forceLoginOrgUUID` alone places no limit on **Sign in with Claude Console**.